Unblocked says that it gives coding agents organizational understanding, meaning knowledge beyond the code such as why it was written a certain way, through three activities. First, it connects context scattered across code, messaging platforms, issue trackers, documentation, and product and production data. Second, it reconciles conflicts between those sources. Third, it enforces the permissions that a team has already set in each tool. These claims appear in the plugin's Claude marketplace listing.